After a reorganization, an administrator at a publishing house needs to rename a Workspace and give it a purple marker so editors can spot it in the Anthropic Console. Her draft request uses the word "purple" as the color.

The Claude API's Update Workspace endpoint, `POST /v1/organizations/workspaces/{workspace_id}`, handles both changes, but each field has a format. `name` is the Workspace's name and must be between 1 and 255 characters long, so an empty string is not allowed. `display_color` is the hex color code that represents the Workspace in the Anthropic Console. It has a maximum length of 7 and must match `^#[0-9A-Fa-f]{6}$`: a `#` followed by exactly six hex digits. A color word or a three-digit shorthand does not fit that pattern.

```json
{
  "display_color": "#6C5BB9",
  "name": "Editorial"
}
```